A travel-booking startup routes all outbound traffic through its own gateway, which tags each request by URL path for an internal dashboard. A developer wants to annotate the Claude traffic with its data-handling status. He is tempted to apply one label to every path that begins with `/v1/`.

The label for the Messages API belongs on one specific path. The Messages API is Claude's direct prompting interface, and its data-handling eligibility applies to the `/v1/messages` endpoint. That endpoint is eligible for zero data retention (ZDR), with restrictions for Covered Models, and it is eligible for HIPAA readiness.

His gateway rule should attach those two statuses to `/v1/messages`, where the app's standard calls for generating itinerary suggestions go. The Messages API's eligibility names only that endpoint, so any other path in the dashboard needs its status looked up separately.